In the deal-tracker skill of Anthropic's investment-banking plugin (GitHub repository anthropics/financial-services), the Stage field takes one of eight values, arranged in this order:

Pre-mandate → Engaged → Marketing → IOI → Diligence → Final bids → Signing → Close

IOI stands for indication of interest. The stage is captured for each deal during Deal Setup, the first step of the skill's workflow.